**Reading the response to a skill version request**

A 200 response whose `type` reads `"skill_version"` is what a client sees in the example reply to `GET /v1/skills/{skill_id}/versions/{version}` on the Claude API. Alongside `type`, the JSON body includes an `id`, a `name`, a `description`, a `skill_id` and a `created_at` timestamp written like "2024-10-30T23:58:27.427722Z". The endpoint is Get Skill Version in the beta Skills API, and the object it sends back is called `BetaSkillVersion`.